Complex client proposals that once took weeks were finished in hours, and 89% of team members worked with AI every day. Those two figures were reported in an Anthropic customer case study as the impact of adopting Claude across a consulting company that specializes in data analytics and AI. The company they describe is Quantium.